Three clients of a small agency have asked for the same thing: an agent that writes a Monday morning marketing recap without being prompted. One client calls Anthropic directly, one works in AWS, and one works in Google Cloud. The agency's lead developer needs to know whether a single approach covers all of them.

Scheduled deployments in Claude Managed Agents, which have an agent start sessions on a recurring cron schedule, are offered on all three platforms: the Claude API, Claude Platform on AWS, and Claude Models on Google Cloud (Anthropic managed). On each one the status is beta, and the beta header is `managed-agents-2026-04-01`. The AWS client needs an extra step. On Claude Platform on AWS the agent must be created with an `execution_identity` IAM role, or creating the deployment returns a 400 error.